**Surely existing MCP clients all break once my server starts disconnecting early as SEP-1699 allows?**

Not necessarily. SEP-1699, the Model Context Protocol (MCP) proposal created on 2025-10-22 for the Streamable HTTP transport, states that an old client talking to a new server faces no backward incompatibility, provided the client already implements proper resuming logic for server-sent events (SSE).

Two points support that. An old client should interpret the server's at-will disconnect the same as a network failure, and the `retry` field, which tells the client how long to wait before reconnecting, is part of the SSE standard. The compatibility statement does not extend to clients lacking proper resuming logic. SEP-1699 is a historical record, so check the current MCP specification as well.